**Present and plausible on every row**

Before a score from an eval of a Claude application is shown to anyone or used in a decision, each result row deserves two questions. Does the row contain every metric it should? Is each value believable as a real measurement? The standard covers all rows and all metrics, and it holds whether the figure is headed for a chat message, a `metrics.md` file or a `report.html` page. Asking those questions across the whole output is the sanity check that precedes reporting.